A graduate student named Devendra wants to learn how Claude can sort survey answers into groups. He has cloned Anthropic's claude-cookbooks repository from GitHub and opened the `capabilities/classification/` folder, but he isn't sure which item to read first or where the sample material is kept.

This folder holds the "Classification with Claude" guide, and its README lists three items:

- `guide.ipynb` is the main tutorial notebook.
- `data/` holds the data files for examples and testing.
- `evaluation/` holds the evaluation scripts, which use Promptfoo.

Since the teaching is in the notebook, Devendra should start with `guide.ipynb`. When he wants to see the data used for examples and tests, he looks in `data/`. Once he is ready for the evaluation step, he turns to `evaluation/`, where `evaluation/README.md` gives the instructions.